Nadia administers Claude for a company on the Enterprise plan. An in-house developer built a Claude Desktop add-on for the engineering wiki, and copies now circulate in chat threads alongside add-ons from elsewhere. She has been keeping a spreadsheet of the ones she prefers staff to use, which nobody reads.

These add-ons are desktop extensions, packaged as MCP Bundles (`.mcpb`): zip archives that hold a local MCP server and a `manifest.json`. Team and Enterprise organizations have controls for them, such as uploads, the allowlist, and device keys. With these controls an organization can upload an extension for its members and limit which extensions members install. Nadia uploads the wiki extension for the organization and replaces her spreadsheet with the allowlist. The steps are in the guide titled "Manage desktop extensions for your organization."